**Q: One of our machines only lets the user add a plugin marketplace from Code, nowhere else in the app. Why?**

Check whether that machine can run Claude's virtual machine. In Claude Desktop on third-party (3P), a marketplace added outside **Code** is fetched inside the virtual machine's sandbox, so on a device that can't run the virtual machine, users can add a marketplace only in **Code**.

The version matters as well. Before Claude Desktop 19.28495.1, users can add a marketplace outside **Code** only on a device that runs tasks in the virtual machine. On those versions, running the virtual machine just for Chat's advanced file analysis isn't enough.